At a conference, a legal aid clinic director is handed a link to a collection of skills built by another clinic, and she wants it included in her future searches. The registry-browser skill of the Legal Builder Hub plugin, in Anthropic's claude-for-legal repository, handles a registry URL that is not yet on the watchlist in three steps.

First, it tells Claude to fetch the URL and validate that it is a skills repo, meaning it has `skills/` or `.claude-plugin/`. Second, Claude is to show what is in it. Third, once she confirms, the registry is added to the watched registries in this file:

```
~/.claude/plugins/config/claude-for-legal/legal-builder-hub/CLAUDE.md
```

The addition depends on her confirmation, so she sees the contents before the watchlist changes.